Four companies supply the customer stories that Anthropic uses to show how financial firms work with Claude: Moody's, IG Group, Commonwealth Bank of Australia, and AIG. Their accounts appear in the practical deployment guide for financial services that Anthropic introduced on May 5, 2026, a guide meant to help leaders chart their own Claude rollout.